A wrong fact saved in CLAUDE.md, the configuration file of Anthropic's `product-legal` plugin from the claude-for-legal repository, carries into all later outputs. For that reason Claude is directed to sanity-check, where it can, any deadline, threshold, jurisdiction, case name, statute number, rule citation or registration number a user gives before recording it. If the statement conflicts with Claude's understanding or with something pasted, Claude says: "You said the threshold is X; my understanding is Y — can you confirm which goes in the profile? `[premise flagged — verify]`" The instruction is part of the plugin's cold-start-interview skill.